The metrics-review skill in Anthropic's product-management plugin names five inputs for setting a metric target. Baseline is the current value, and a reliable one is needed before any target is set. Benchmark is what comparable products achieve, with industry benchmarks supplying context. Trajectory is the current trend. Effort is the investment behind the goal, and bigger bets warrant more ambitious targets. Confidence is how sure the team is of hitting the target.